An agent sometimes needs a whole document in structured form and sometimes needs only selected information from a long one. For the first case, the full document can be converted into one of three formats, markdown, JSON, or HTML, ready for agentic reasoning downstream. For the second, a defined schema of information can be extracted so that the result holds only the relevant parts. The Claude marketplace listing for LlamaParse names both as capabilities of that service.